After hearing that Claude can type spoken words into other programs, a high school history teacher opens Claude Desktop on his Mac and looks for the switch. He has lesson notes to draft and would like to speak them.

The feature he wants is quick write, announced in beta on December 17, 2026, which lets users dictate with Claude into other apps. To enable it, he takes these steps:

1. In Claude Desktop, go to Settings > Desktop app.
2. Under Quick write, turn on Dictate anywhere.
3. On macOS, allow Accessibility and Microphone access when asked.

The third step applies to him because he is on macOS. Once Dictate anywhere is on and both kinds of access are allowed, he holds Right Command, speaks, and the text is typed where his cursor is.